**Q: Can I get a token report by claude.ai Project name, split by team as well?**

Not in that form. The `claude_project_id` dimension on the Claude API's beta endpoint `GET /v1/organizations/analytics/usage` returns the Project ID, for example `claude_proj_...` or `chan_...`, and never the Project name.

The team split isn't allowed either. Teams are RBAC groups in this report, and grouping by `claude_project_id` cannot be combined with `group_by[]=rbac_group_id` or with the `rbac_group_ids[]` filter.

Check your plan too. This dimension is for Claude Enterprise organizations only, and where an organization can't use it, a request that groups or filters by it gets a 400.